**Checking extra files that a model requests mid-skill over MCP**

Partway through a workflow, a model may need a checklist or other reference that belongs to the active skill. The Model Context Protocol (MCP) host withholds that content until its byte size and digest have been verified, and delivers it with the server origin. For skills with a manifest, the URI is first resolved inside the manifest that the host retained. The Skills extension repeats this cycle for each supporting file, and the fetch itself is a `resources/read` request.